Mei is designing a spreadsheet export of member spending caps for her nonprofit's operations board. She needs to know which columns each row can supply before she lays out the sheet.

Every entry in `items` from `anthropic_effective_spend_limits`, a data source in the public-beta Anthropic Terraform provider, carries nine read-only attributes: `actor`, `amount`, `auto_raise`, `currency`, `period`, `period_to_date_spend`, `scope`, `source` and `spend_limit_id`.

The `period` column matters for reading the rest. It names the period that the row's effective limit and spend are reported for, and its value is one of "daily", "monthly" or "weekly". A limit figure is only meaningful next to its period, so Mei keeps them side by side.

```hcl
output "periods" {
  value = [for row in data.anthropic_effective_spend_limits.all.items : row.period]
}

data "anthropic_effective_spend_limits" "all" {}
```